Before sending a two-line request to Claude Code, a research software developer at a university wonders how to tell whether she has said enough. Anthropic's agentic coding guide offers a check: treat Claude like an engineer. She should ask herself whether a teammate would understand exactly what is wanted, based on the prompt alone. If the answer is no, she should anticipate the questions that teammate would ask, or the details they would want clarified before starting work, and give those to Claude proactively. The guide observes that many developers expect Claude Code to read their minds and are then frustrated by subpar results. It also notes that, as with any AI agent, the right structure, contents and order are critical for optimal results.